**Claude for M365 in large PowerPoint presentations**

Claude for M365 works inside PowerPoint, sending each step to the app and waiting for it to finish. In a large presentation, ask Claude to change a few slides at a time. Slide count is a guide to when this matters: presentations under 100 slides work well, 100 to 199 slides carry higher risk and call for narrower requests, and 200 or more are used at your own risk. The risk rises steadily, with no sharp threshold.